# The legal hold status report in the litigation-legal plugin

A legal hold is a notice telling custodians, the people who hold potentially relevant material, to preserve it for a dispute or investigation. The litigation-legal plugin in Anthropic's claude-for-legal GitHub repository includes a `legal-hold` skill whose `--status` mode reports on holds across every matter at once. It draws its data from `_log.yaml`, the plugin's matter log. A user can run `/legal-hold --status` as a command of its own, giving no matter slug (the short identifier of a single matter), or `/portfolio-status` can invoke it to fill a section of the portfolio rollup.

The report follows this template:

```markdown
# Legal Hold Status — [today]

## Active holds

| Matter | Issued | Last refresh | Next refresh | Custodians | Status |
|---|---|---|---|---|---|
| [slug] | [date] | [date] | [date] | [N] | [ok / ⚠️ refresh due / ❌ overdue] |

## ⚠️ Attention

- **Refresh overdue:** [list slugs where next_refresh < today]
- **Refresh due within 30 days:** [list]
- **Matters active without hold issued:** [list — high/critical risk first]
- **Matters closed with hold still active:** [list — consider release]

## Recently released

[last 5 released holds with dates]
```

The first part, "Active holds", gives one row per matter: when the hold was issued, when it was last refreshed, when the next refresh falls, how many custodians it covers, and whether it is ok, due for refresh or overdue. A refresh is a periodic reaffirmation of the hold.

"Attention" sorts problems into four lists. Two concern timing: refreshes whose `next_refresh` date has already passed, and refreshes coming up within 30 days. Two concern mismatches between a matter and its hold: active matters that have no hold, ordered with high and critical risk at the top, and closed matters still under a hold, which are candidates for release.

The closing part, "Recently released", shows the last 5 holds to be released, each with its date.